# Incident Walkthrough: Usage Paused on Self-Serve Claude Enterprise

Consider an organization on self-serve Claude Enterprise whose members find one morning that usage has stopped.

**Immediate cause.** Self-serve Enterprise runs on prepaid credits, and usage pauses when they run out. A sales-assisted contract works differently, with consumption billed monthly in arrears.

**Why groups with light usage were affected.** The consumption pool is organization-wide. A heavy month in one group draws from everyone's pool, and the bill follows consumption, not headcount alone.

**Why nothing slowed the heavy group.** Whether one group can run the pool down depends on the spend caps, which are ceilings that admins choose to set. None of the three cap levels is mandatory, and a level without a cap is unlimited. In this scenario, no cap restrained the group.

**A contributing factor.** Several members had created scheduled tasks in Cowork and then stopped paying attention to them. An agentic task, one in which Claude takes many steps on its own, goes on drawing from the pool after its owner stops managing it. Cowork scheduled tasks consume on their cadence regardless of whether anyone is watching.

**Follow-up.** Admins can set caps at the levels that were left open. For the abandoned tasks, no dedicated admin control exists today, so members have to handle them: scope each task, point it at the files that matter, review scheduled tasks regularly, and delete the ones that are no longer needed.